**How do I raise a notification from an action handler in the email-agent demo, and can its severity depend on what the action found?**

Use `context.notify(message, { type, priority })`. Handlers in the email-agent demo (anthropics/claude-agent-sdk-demos) are the TypeScript functions behind one-click actions, and they can compute both options at run time. The "Label Urgent Customer Support Emails" action shows the pattern. When it finds urgent emails, it sends `type: "warning"` with `priority: "high"`. When it finds none, it sends `type: "info"` with `priority: "normal"`.

```typescript
context.notify(summaryMsg, {
  type: urgentEmails.length > 0 ? "warning" : "info",
  priority: urgentEmails.length > 0 ? "high" : "normal"
});
```

Here `summaryMsg` either reports how many urgent emails were labeled and how many came from VIP customers, or reads "No urgent support emails found".